The Events extension for the Model Context Protocol (MCP), defined in SEP-3415 (created 2026-10-05, status Final), supports reliable, ordered event delivery but does not mandate it. Its cursor, an opaque position that a client uses to resume after a disconnect, makes at-least-once delivery with replay achievable when the upstream system is durable. Many upstream systems are push-only and keep no history, and a reliability mandate would force their servers to fake it. Such a server may opt out by returning `cursor: null`.